**When to use Claude Code's append flags**

`--append-system-prompt` and `--append-system-prompt-file` add your text to Claude Code's default system prompt. They fit cases where Claude should still be a coding assistant and also follow extra rules of yours: instructions for one invocation, output formatting, or domain context for a `-p` (print mode) script.

```bash
claude --append-system-prompt "Always use TypeScript"
```

Because appending keeps the default tool guidance, safety instructions, and coding conventions, your text only has to cover what differs.